A tabletop role-playing companion app switched its combat narration to Claude's quicker responses at the start of February 2026. The developer now wants each day's tokens for that quicker traffic alone, split by model.

Fast mode usage shows up as the `speed` dimension in the usage report of the legacy Usage and Cost API, which makes it possible to monitor standard versus fast mode traffic. Filtering with `speeds[]=fast` keeps only fast mode, and `group_by[]=model` splits the week per model:

```bash
curl "https://api.anthropic.com/v1/organizations/usage_report/messages?starting_at=2026-02-01T00:00:00Z&ending_at=2026-02-08T00:00:00Z&speeds[]=fast&group_by[]=model&bucket_width=1d" \
  -H "anthropic-version: 2026-10-21" \
  -H "x-api-key: $ANTHROPIC_ADMIN_KEY"
```

`bucket_width=1d` gives one interval per day. The key must be an Admin API credential for a Claude Console organization. Since this API is legacy, new integrations belong on the Usage and Cost Analytics API, which is in beta.